A colleague may be unable to use a member's plugin even though a share names them. Each share works only while the organization has that kind of sharing turned on in claude.ai. To see which kind applies, inspect the share's target in the Claude Enterprise Plugins API: one person appears as `organization_member` with a `user_id`, a group as `rbac_group`, and all members as `organization`. The shares list can be narrowed to one kind with the `target_type` filter.

```json
{ "type": "organization_member", "user_id": "user_01WCz9BvGLdMYRUMmcAxMWvW" }
```